Months ago, Kofi cut down Claude Code's background network activity with a line in `~/.zshrc`. Now he wants auto-updates and `/feedback` back, so he changed the value from `1` to `0`. Claude Code still doesn't update.

The line sets `CLAUDE_CODE_DISABLE_NONESSENTIAL_TRAFFIC`, and this variable behaves unlike most of Claude Code's on/off variables. Any non-empty value disables the nonessential traffic, which means `0` and `false` disable it just as `1` does. The traffic is allowed again only when the variable is unset. Kofi deletes the line from `~/.zshrc`, then clears the value in his open shell:

```bash
unset CLAUDE_CODE_DISABLE_NONESSENTIAL_TRAFFIC
claude
```

Had the variable been in the `env` block of a `settings.json` file, he would remove the entry and relaunch, since a removal takes effect the next time `claude` launches.